Whenever a storm cancels sailings, a ferry operator's inbox fills with near-identical messages: "Is the 4:10 running?" and "Can I get my money back?" Each one needs only a category, and there are a great many of them. The developer wonders how hard the model has to work on messages this plain.

Claude Haiku 5.5 at `low` effort handles simple, high-volume requests such as ticket classification. Effort is a request setting on the Claude API, passed in the Python SDK through `output_config`. Here `classification_prompt` is the prompt string containing the passenger's message:

```python
client = anthropic.Anthropic()

message = client.messages.create(
    model="claude-haiku-5-5",
    max_tokens=2048,
    output_config={"effort": "low"},
    messages=[{"role": "user", "content": classification_prompt}],
)
```

Claude Haiku 5.5 is also the fastest and most cost-effective current Claude model. Classification that calls for complex reasoning is a different case, where the larger Sonnet model may be chosen.